A logistics company runs its route-planning agent on its own machines. After a memory-store mount error on a worker, the session just sits there doing nothing. The developer repairs the mount and considers starting over with a new session.

The existing session can be retried. In Claude Managed Agents (beta), when a session uses a self-hosted environment and its worker fails the work item that it claimed, the session stays `idle`. Sending `user.interrupt` puts the work back in the queue, and the next worker claim tries it again. With the Python SDK:

```python
client.beta.sessions.events.send(
    session.id,
    events=[{"type": "user.interrupt"}],
)
```

This case is an exception worth remembering, because an interrupt against a thread idle with `end_turn` or `budget_reached` does nothing. Here the interrupt is what triggers the retry.